Halfway through a diabetes trial, a volunteer asks the study nurse whether he can change his mind about having his samples kept for later research, and whether he could still do so years from now. If the trial's protocol adopted the example text in Section 10.1.4 of the FDA/NIH clinical protocol template, the answer depends on timing. That template is an asset of the clinical-trial-protocol skill in Anthropic's anthropics/healthcare repository.

During the conduct of the study, an individual participant can choose to withdraw consent to have biological specimens stored for future research. The example then adds a warning: "However, withdrawal of consent with regard to biosample storage may not be possible after the study is completed." The nurse can tell him that he may withdraw now, while the trial is running, but that the option may not remain once it ends.